A startup founder has the hash of a crypto payment from a customer and wants to know which open invoice it settles. She is not sure whether the company's accounting system is even hooked up to TRES.

The TRES Finance plugin's `tres-invoice-bill-matching` skill for Claude Code has a query for each part of this. It checks ERP connections with the TRES `integration` query filtered on `isErp=true`; an ERP here means Xero, QuickBooks Online or NetSuite. Step 1 of the skill runs this, once per session:

```graphql
query { integration(first: 50) { results { id integratedApp isErp connectionStatus companyName } } }
```

For her hash, the skill uses the `transaction(identifier:)` query, which fetches a transaction by its hash. Both are read operations, in keeping with the skill's rule to fetch the current state of the records before showing a change summary.